# Predict the result: Claude Go SDK v2 messages

Version 2 of the Claude Go SDK (API version `2026-10-21`) makes `MessageParam` a union whose fields `OfUser`, `OfAssistant` and `OfSystem` each hold a pointer to a role-specific struct. Work out each outcome before reading the answer.

**Case 1**

```go
var message anthropic.MessageParam
role := message.GetRole()
```

`role` is `nil`, because no field of the union is set. Once a field is set, `GetRole()` returns a pointer to the role as a `string`. You can't compare the result with `MessageParamRole` or `BetaMessageParamRole` constants, since those types and constants were removed. Testing a field is the alternative:

```go
if message.OfUser != nil {
	blocks = message.OfUser.Content
}
```

**Case 2**

```go
duplicate := original
duplicate.OfUser.Content = blocks
```

`original` changes too, because both values point to one message. Under v1, `MessageParam` was a single struct with `Role` and `Content`, and assigning `duplicate.Content` left the original alone.

**Case 3**

`mcp.ToMessage` receives a message whose role is neither `user` nor `assistant`. In v2 it returns an `*mcp.UnsupportedValueError`. Version 1 copied any role into the resulting message.

**Case 4**

A call passes `anthropic.NewBetaTextBlock("Be brief.")` to `NewBetaSystemMessage`. The block has the wrong type for v2, where that function takes `BetaSystemMessageParamContentUnion` values:

```go
anthropic.BetaSystemMessageParamContentUnion{
	OfText: &anthropic.BetaTextBlockParam{Text: "Be brief."},
}
```

That union covers `text`, `tool_addition` and `tool_removal` blocks, and `BetaSystemMessageParam.Content` is a slice of it. Outside beta, `SystemMessageParam.Content` is a `[]TextBlockParam`.